A school-enrollment helper feels slow. After submitting each form page, Claude spends another call asking for a picture to see whether the click worked.

The application can supply that picture unasked. With the browser use tool (`browser_toolset_20260801` on the Claude API), any result other than a tab-management result may also carry an `image` block, typically a screenshot taken after the action. Claude then receives the outcome without a separate `screenshot` call. A `left_click` result, for example, can hold the text `Clicked element ref_2.` together with an image of the updated form.

The exceptions are `new_tab`, `list_tabs`, `switch_tab`, and `close_tab`, which must return exactly one `browser_state` block. When one turn contains several calls, the application can attach the screenshot to the last result that isn't a tab-management call.